Writing a horoscope newsletter generator, a Ruby developer wants to give Claude Opus 5.6 (`claude-opus-5-6`) a standing voice: warm, brief, slightly cryptic. They type `system:` from habit and then go hunting for a class to wrap the instruction text in.

The Anthropic Ruby SDK spells the system prompt keyword `system_:`. The trailing underscore is deliberate, because it avoids shadowing Ruby's own `Kernel#system`. No wrapper class is needed either: the keyword takes an array of text blocks, and plain hashes work thanks to the SDK's `OrHash` type alias.

```ruby
message = client.messages.create(
  model: :"claude-opus-5-6",
  max_tokens: 16000,
  system_: [
    { type: "text", text: "Write warmly, briefly and a little cryptically." }
  ],
  messages: [{ role: "user", content: "This week for Libra" }]
)
```

If the instructions later grow long and the developer wants prompt caching, `cache_control: { type: "ephemeral" }` goes on the last block in that array.